**Two places where self-hosting changes the rules for session threads**

Session threads, the per-agent threads of a multiagent session, are always on in the Claude Managed Agents API. They are in beta for all models, and requests require the `managed-agents-2026-04-01` header. A beta header gives access to experimental features and new model capabilities before they join the standard API. Self-hosting matters in two separate areas.

*The approval shortcut.* When a thread waits on the client, its idle event lists pending event IDs in `stop_reason.event_ids`. This Python loop, placed in the tool confirmation handler's event loop with `stop` as that stop reason, allows each call by sending its ID as `tool_use_id`:

```python
for event_id in stop.event_ids:
    client.beta.sessions.events.send(
        session.id,
        events=[
            {
                "type": "user.tool_confirmation",
                "tool_use_id": event_id,
                "result": "allow",
            }
        ],
    )
```

Don't use the loop if the session runs in a self-hosted sandbox. It is equally off limits in a session that has custom tools, whose calls are answered with `user.custom_tool_result` instead. Even where the loop is permitted, a confirmation can return 400 if the call's own event hasn't reached the primary thread (the session-level stream) yet.

*Data retention.* Managed Agents is not eligible for zero data retention (ZDR), with one exception: self-hosted Managed Agents under Legacy ZDR. Sessions are stateful resources, and a transcript persists until you delete it. The exception concerns ZDR only. HIPAA ineligibility applies to all Managed Agents sub-features.